**`proxyAuthHelper` and Claude for Government**

`proxyAuthHelper` is one of six Claude Code settings that the organization's Claude for Government settings turn off after a user signs in through the gateway, wherever the setting was defined. An agency whose proxy needs `proxyAuthHelper` should raise this with its Anthropic representative before it deploys the Claude Code command-line tool. The same representative handles access requests, since Claude Code is in early access in Claude for Government.